**Every new conversation with Claude starts with me re-explaining our release checklist. There has to be a better way, right?**

There is, and this is a good case for an Agent Skill. Skills are reusable, filesystem-based resources that give Claude workflows, context, and best practices for a domain. You create the Skill once, it loads on demand, and Claude uses it automatically when it is available and relevant to the request. The checklist no longer has to be repeated across conversations.

Prompts serve a different purpose. A prompt is a conversation-level instruction for a one-off task, so something like "shorten this one changelog entry" belongs in a prompt. Guidance that comes up again and again, like your checklist, belongs in a Skill.